Each follow-up message in a beekeeping advice chat takes a detour. The first-choice Claude model declined a question early on and a backup model answered, yet every later turn goes to the first model again.

The chat uses client-side fallback, a beta SDK middleware that retries a refused request on a developer-supplied list of fallback models. The middleware relies on a state object to record which model answered. This developer left the object off the follow-up requests, so nothing carried that record from one turn to the next and each turn began at the first model.

The repair is to keep one state object for the conversation and pass that same object with each of its requests, from the opening question to the last. Each client should still have its own state: one shared with a middleware that has a longer fallback list produces an index-out-of-bounds error.